Starting a new Claude Code cloud session from a terminal and sending a message to one that already exists use the same flag. A task description alone, as in `claude --cloud "Fix the authentication bug in src/auth/login.ts"`, produces a fresh session on claude.ai for the repository you're in. Adding `-p` and pointing at a session ID or claude.ai/code URL, as in `claude -p "your message" --cloud <session-id>`, queues the message into that session instead. Both forms rely on `--cloud`, which needs a claude.ai account.